`scope` in the `azure` credentials block says which app registration a self-hosted Claude Managed Agents server requests Microsoft Entra ID tokens for when it calls your model gateway. Build the value from the gateway registration's application ID URI or application ID, with `/.default` appended.

```yaml
inference:
  credentials:
    supplier: azure
    azure: { scope: "api://11111111-2222-3333-4444-555555555555/.default" }
```

Use the gateway's own registration and no other. A token for a different resource would allow whoever runs the gateway to act as the server at that resource.